**Q: I build analytics tooling. My understanding is that the MT Newswires MCP server's news is meant for software to consume, and not only for people to read. Correct?**

Yes, by the company's own account. In its Claude marketplace listing, MT Newswires calls the news from its MCP server "Structured and machine-readable" and says that it integrates into three kinds of system: AI, trading and analytics. Analytics tooling like yours falls under the third.

MT Newswires describes what those systems receive as "scalable, reliable, event-driven intelligence", and it says that this comes from the MT Newswires global newsroom. All of these descriptions are the vendor's claims about its own product.